**I gave `/code-review ultra` a base branch that's already in my clone, and Claude Code still can't find a merge-base. What does it want me to try?**

The ultrareview needs a merge-base, a commit that your branch and the base branch share, and it didn't find one. Claude Code tailors the hint after `Could not find merge-base` to what it observed. For a base branch that you passed and that was already present in your clone, the hint reads:

```text
Make sure <branch> exists locally or on origin (try `git fetch origin <branch>`)
```

Confirm that the branch exists locally or on origin, then try the fetch with your branch name filled in, for example `git fetch origin develop`.